# Quick reference: spreading work out in the current and earlier Claude Desktop layouts

The Code tab of Claude Desktop has a current layout and an earlier one, and some controls sit in different places. A new session that shows the environment above the prompt box, not under it, is on the earlier layout.

**Acting on tasks that Claude suggests in the chat**

- Current layout (local, SSH, and cloud sessions): if several tasks are suggested together, **Start all** launches one session per task so they proceed in parallel. **Do it here** passes the suggested work to Claude as a message in the session you're in.
- Earlier layout: look for the **Suggested task** card. The label on its main button, for example **Start with worktree** or **Send to cloud**, names where the work will run. Click the caret beside the button to reach **Do it here** and the other choices.

**Choosing repositories for a cloud session**

Claude Code cloud sessions support more than one repository.

- Current layout: select a cloud environment first, then choose repositories in the row under the prompt box.
- Earlier layout: choose them above the prompt box, and click **+** next to the selected repository to add one more.

**Coordinating many cloud sessions**

For a single body of work that needs a large number of cloud sessions, a project is the feature to use. Claude starts and tracks those sessions on your behalf from one conversation.